A game-modding platform wants an agent that fixes broken builds inside its own locked-down sandboxes, where only a package mirror and a few download sites are reachable. The developer doubts that a hosted agent has ever been measured that way.

Claude Managed Agents was. On August 27 to 28, 2026, Anthropic ran Terminal-Bench 3, a public terminal-agent benchmark of 74 tasks, on it with two custom tools in place of the platform's built-in ones: a shell and a file editor, both executed by the evaluation harness in each task's own container.

The agent lacked general internet access. Containers could reach an internal package mirror, a short list of download sites including GitHub and the Python Package Index, and a few task-specific sites. Eight tasks had no network whatsoever. The modding platform can follow that shape with custom shell and editor tools run in its sandboxes.